If an application uses any Claude Fable, Opus, Sonnet or Haiku model for keep-tail compaction on the Claude API, the same model is listed on one of the AWS offerings as well. The 14 shared models are Haiku 5.5; Sonnet 4.6, 5, 5.5 and 5.6; Opus 4.6, 4.7, 4.8, 5, 5.5 and 5.6; and Fable 5, 5.1 and 5.2. They can condense earlier turns and retain the newest ones word for word, in beta, on Claude Platform on AWS, whose list for this feature has no Mythos model.